Evaluating a voice agent from Claude draws on a family of tools sharing the prefix `agents.evals`. Evals are managed with `agents.evals.create`, `agents.evals.update`, `agents.evals.delete` and `agents.evals.list`, while `agents.evals.generate` and `agents.evals.run` generate and run them. The family also has `agents.evals.runs.list`, `agents.evals.runs.suggest_fix`, `agents.evals.suggest_prompt_fix`, `agents.evals.trends.get` and `agents.evals.character.set`. Each of these is listed among the tools of Speko, a voice AI plugin in the Claude marketplace.